Two different IDs sit on every session work item claimed by a self-hosted Claude Managed Agents worker, and the item handler expects each in its own argument. The session's ID is nested under the item's data: `work.data.id`, or `item.Data.ID` in Go. The ID of the work item itself is at the top level: `work.id`, or `item.ID` in Go. For the credential that lets the worker mount memory stores, read `work.secret` (`item.Secret` in Go). Go code finds the owning environment's ID at `item.EnvironmentID`.